**Q: What is the MCP Progressive Disclosure Working Group actively working on right now, and who's driving it?**

The agenda item marked In Progress is requirements alignment, and all of the group's facilitators champion it. The work consists of reviewing approaches to organizing Model Context Protocol (MCP) primitives (Tools, Resources, Prompts, Tasks) and identifying common requirements and gaps. The other two listed items, an experimental findings section in the repository and MCP Grouping Convention v0.1, are only proposed. The Progressive Disclosure Working Group treats this agenda as not exhaustive, and it will evolve as the group identifies new areas of interest.